A research lab's manager asked a visiting student to join the lab's Anthropic organization, and then the visit was cancelled. Henrik, the lab's programmer, needs to see who has been asked in and take back that one request from a small Go utility.

He can do both with `client.Organization.Invites` in the Anthropic Go SDK. `List` accepts an `anthropic.OrganizationInviteListParams` query, calls GET /v1/organizations/invites, and returns `*pagination.Page[anthropic.OrganizationInvite]`, a page of the organization's invites. `Delete` needs only the context and the invite's ID. It calls DELETE /v1/organizations/invites/{invite_id}, and its result has its own type, `*anthropic.OrganizationInviteDeleteResponse`, rather than the invite type.

```go
page, err := client.Organization.Invites.List(ctx, anthropic.OrganizationInviteListParams{})
if err != nil {
	return err
}
// find the student's invite in page, then:
deleted, err := client.Organization.Invites.Delete(ctx, inviteID)
```